**Where can I see what we've used and what it cost?**

*First month on Claude Models on Google Cloud (Anthropic managed). I'd like to eyeball our consumption now and then, and eventually pull it into an internal dashboard. What are my options?*

For a quick look, open the Claude Console and check the **Usage** and **Cost** pages, which show usage and cost data for Claude Models on Google Cloud (Anthropic managed).

For the dashboard, query the Usage and Cost Analytics API, which is in beta. On this offering, usage and cost endpoints use the base URL without the workspace. Of the three predefined IAM roles, only `roles/claude.admin` allows those calls. You authenticate with Google Cloud credentials, because API keys, including Admin API keys, aren't supported here.